For everyday work with Claude Code, Claude Academy teaches a four-step sequence of explore → plan → code → commit, then context management, then code review. A developer who wants lessons on any of those three subjects should open the Claude Code 101 course and go to the part where they are collected, which is titled "Daily workflows".